**Q: I know Claude Code connects to MCP servers. Can it go the other way, so my app uses Claude Code's tools?**

It can. Claude Code runs as a Model Context Protocol (MCP) server with this command:

```bash
claude mcp serve
```

That starts a stdio MCP server, one that communicates over stdin and stdout, which other applications can connect to. The command keeps running in your terminal while it waits for a client, so not getting your prompt back is normal.

Plan for one responsibility before you connect anything. The server only exposes Claude Code's tools to your client. Asking the user to confirm individual tool calls is your client's job, and you have to implement that confirmation yourself.